# Comparing two licenses in the anthropics/skills third-party notices

Anthropic's anthropics/skills repository reproduces several licenses in THIRD_PARTY_NOTICES.md. Two of them are the MIT-CMU License (HPND) and the SIL Open Font License v1.1 (OFL).

**Coverage.** The MIT-CMU License applies to Pillow. The OFL applies to 27 fonts. Twenty-two are listed without a Reserved Font Name: Arsenal SC, Big Shoulders, Boldonse, Bricolage Grotesque, Crimson Pro, DM Mono, Geist Mono, Gloock, Instrument Sans, JetBrains Mono, Jura, National Park, Nothing You Could Do, Outfit, Pixelify Sans, Poiret One, Red Hat Mono, Silkscreen, Smooch Sans, Tektur, Work Sans and Young Serif. The other five are Erica One, IBM Plex Mono, Italiana, Libre Baskerville and Lora.

**Treatment of names.** Under the OFL, a Reserved Font Name is a name specified as such after the copyright statement, and the preamble says derivative works are not to use it. Four of the five fonts reserve their own names: "Erica One", "Italiana", "Libre Baskerville" and "Lora". IBM Plex Mono, copyright 2017 IBM Corp., reserves "Plex". The MIT-CMU License protects names in another way: advertising or publicity about distributing the software cannot name Secret Labs AB or the author without specific, written prior permission.

**Pillow's permission and notices.** Pillow and its documentation may be used, copied, modified and distributed for any purpose without fee. Every copy needs the copyright notice, and supporting documentation needs that notice together with the permission notice.

**Pillow's disclaimer.** Secret Labs AB and the author disclaim all warranties, implied merchantability and fitness included. They accept no liability for special, indirect or consequential damages, or for any damages from lost use, data or profits, arising from the software's use or performance.